**We're designing an internal assistant that every department will plug tools into, probably over a thousand eventually. What goes wrong if we just hand Claude the whole list each time?**

Two things degrade as the library grows. The first is context bloat: definitions fill the context window before Claude has done any work. The second is tool selection accuracy, because picking correctly gets harder among many candidates.

The Claude Platform feature built for this scale is the tool search tool, available on Claude 4.5 and later models. Claude searches your catalog and loads only the tools that a request calls for, which makes hundreds or thousands of tools workable. You add a search variant to `tools`, still supply all definitions in the request, and mark those that should load on demand with `defer_loading: true`.